Greta administers Windows laptops whose developers reach Claude Code through Bedrock. After an update she notices two things: Claude now runs PowerShell commands though nobody turned that on, and those commands carry a flag that bypasses the execution policy she set.

Both trace to Claude Code 2.1.143 (May 15, 2026). That release enabled the PowerShell tool by default on Windows for Bedrock, Vertex and Foundry users, and it made the PowerShell tool pass `-ExecutionPolicy Bypass`.

Each change has its own opt-out environment variable. To stop passing the bypass flag:

```
CLAUDE_CODE_POWERSHELL_RESPECT_EXECUTION_POLICY=1
```

To opt out of the PowerShell tool being enabled:

```
CLAUDE_CODE_USE_POWERSHELL_TOOL=0
```

If Greta is content for Claude to use PowerShell under her execution policy, she sets only the first. The second fits if she does not want the tool at all.